Nothing changed on the Google Cloud side, yet Kwame, the on-call engineer at an agricultural data company, finds that a region no longer applies the team's own Cloud Storage bucket for Claude on Google Cloud's Agent Platform. He has spent the afternoon rereading bucket settings.

He should look at the region's status through the Claude API's Get Google-Managed Project Data Controls endpoint, `GET /v1/organizations/providers/google/projects/{project_number}/data_controls`. Because it is in beta, he sends `google-managed-data-controls-2026-09-01` in the `anthropic-beta` header, and his organization must have proved that it owns the project.

Inside the enabled `storage` control, a `status` entry whose `type` is `suspended` means that Anthropic has withdrawn or paused its approval of customer-owned storage for this project, so the region does not apply the storage control. This status concerns Anthropic's approval, whereas `failed` means the bucket did not pass verification. The `suspended` entry has `type` and `effective_bucket`, with no `failed_checks` array.